**Q: I just came across litigation-legal in Anthropic's claude-for-legal repo. What does it actually do for an in-house lawyer?**

The Litigation Counsel Plugin (litigation-legal), published in the GitHub repository anthropics/claude-for-legal, supports in-house litigation counsel who manage a portfolio of matters. It works in three stages. A one-time setup called cold-start records your risk calibration, your dispute landscape and your house style, and that record becomes the frame against which every matter is triaged. Uniform intake then turns each new matter into a structured log entry plus a history file for that matter. Finally, status rollups across the portfolio and deep-dive briefings on individual matters read from the log.